A wedding-planning assistant talks with couples for months, and its developer currently deletes the oldest messages whenever a chat gets too big. Couples notice when the venue they chose in March is forgotten. On Claude Platform, keep-tail compaction handles this better: the Messages API summarizes the older messages, and the app sends the recent turns word for word after that summary. The feature is in beta and works only on select models, Claude Opus 5.6 on the Claude API among them. It requires the beta header `compact-2026-09-04`, which both the compaction request and the request that continues from the summary carry. In the Python SDK, the header goes in `betas`:

```python
summary = client.beta.messages.create(
    model="claude-opus-5-6",
    max_tokens=16000,
    betas=["compact-2026-09-04"],
    messages=older,  # the messages before the cut
    compaction={"type": "summarize"},
)
```